**Decoding a `jsonschema` struct tag**

*Someone reading inherited code asks:* This is in our Claude integration, and I can't find a schema file anywhere. What does the second tag do?

```go
type GetWeatherInput struct {
    City string `json:"city" jsonschema:"required,description=The city name"`
}
```

*Answer:* There is no schema file because the struct takes its place. With the Anthropic Go SDK's tool runner (beta), you describe a tool's input as a Go struct, and the JSON schema is generated automatically from its tags. Here `json:"city"` names the property `city`. Inside the `jsonschema` tag, `required` makes the property mandatory, and `description=The city name` gives it the description "The city name". The struct is used as the input type of the handler passed to `toolrunner.NewBetaToolFromJSONSchema`.